An auction house lets a coding agent set up its lot-description writer, and the team lead wants to review every setting before anything is created.

For Claude Managed Agents files, the `ant` CLI (2.18.0 or later) offers a preview that prints the full plan, every field included, and changes nothing:

```sh
ant apply --dry-run -v agents/lot-writer.md environments/lot-writer.yaml
```

The coding agent shows the lead that output. Its shell has no terminal, so a plain `ant apply` there only prints the plan and exits. It applies only with `--yes`, and that flag represents the user's approval, so the coding agent adds it after the lead says to go ahead.

If the plan would create or change anything the coding agent did not write, it stops and asks. `--force` and `--prune` are also the lead's decision, and the coding agent never adds them on its own.